**Grey, outline or figure: how the floor schematic shows gaps**

Missing data is coloured grey on the floor schematic and is never shown as 0%. Data that yields no computable OEE (overall equipment effectiveness) is also grey, labelled *OEE N/A* with its reason, while an unconfirmed mapping gets a neutral outline and no number. Every value drawn comes from the run's figures block, which holds the numbers already computed in code, so the drawing adds no calculation. These rules apply when the plant profile contains a `### Floor layout - <site>` section, and they belong to `daily-production-report`, the morning report skill in Claude for Manufacturing.